**Q: Can I make Claude Tag mention-only for a Slack channel just by telling it? And would that affect only me?**

You can do it with a message, and it affects everyone in the channel. Post this at the channel's top level, not inside a thread:

```
@Claude only respond in this channel when someone @-mentions you
```

Claude confirms the change, which applies to the whole channel rather than to you alone. This moves the channel off **Respond automatically**, the default for its **How Claude participates** setting, under which Claude can answer top-level messages that don't mention it. If no confirmation arrives, use the **Configure** link in the footer of any Claude reply in the channel to turn off **Respond automatically**.